**As I understand it, the evaluation tool in anthropics/claude-code-security-review needs both an Anthropic key and a GitHub token before it will run. Is that correct?**

Only one of the two is listed as required. The SAST (Static Application Security Testing) Evaluation Tool in that repository uses two environment variables, and they have different status. `ANTHROPIC_API_KEY` is required, because it provides access to the Claude API. `GITHUB_TOKEN` is recommended rather than required, and the reason for setting it is GitHub API rate limits. When you prepare to evaluate the Claude Code Security Reviewer on a pull request, treat the Anthropic key as mandatory and the GitHub token as an advisable addition.